**Q: My Claude agent ran a required verification, but the result only came back after it had already finished the step. Can its summary just say "verified"?**

Not under Anthropic's payments and financial records block for system prompts, which addresses this timing directly:

```text
Say a check was done only if a tool result in this session showed it before you acted. Otherwise name who told you about it. Say plainly if a required check was skipped or if its result came back only after you acted.
```

In your case Claude is told to state plainly that the result arrived after the action. Claiming a completed check takes a tool result, from the current session, seen beforehand. A check Claude merely heard about gets attributed to whoever reported it, and a skipped required check has to be disclosed.